**Tracing an unexpected prompt-cache write by TTL**

When a Claude API response shows cache writes that you can't account for, the total in `cache_creation_input_tokens` does not reveal what kind of entry was written. Knowing whether the tokens went into 5-minute or 1-hour entries narrows down the origin. The response supplies both numbers: `ephemeral_5m_input_tokens` counts the shorter time to live, and `ephemeral_1h_input_tokens` counts the longer. Look for the pair inside the `usage` object, under `usage.cache_creation`.